Over several months, a freelance event planner named Rosa linked Claude to a few outside services. Before starting on a new client's wedding, she wants to know whether her calendar was one of them or whether she only meant to add it.

Those links are MCP connectors, which connect Claude to an external service such as files, a calendar, an issue tracker, or an internal API so that Claude can read from it and act in it. Claude lists the ones a user has added on the **Your connectors** page:

https://claude.ai/customize/connectors/yours

Rosa opens that address and looks for her calendar in the list. If it isn't there, she can add a connector in claude.ai or the Claude desktop app from **Customize** in the sidebar, or from **Plugins** if her sidebar shows that instead.